**A 400 from `bedrock-runtime` when caching prompts**

If a Claude request to Amazon Bedrock's `bedrock-runtime` endpoint fails with a 400 and carries `cache_control` at the top level, that field is one the endpoint rejects. The fix is to switch to explicit cache breakpoints. The top-level form is automatic prompt caching, a feature with GA status on the Claude API, Claude Platform on AWS, Bedrock, Vertex AI and Microsoft Foundry, with this Bedrock endpoint as the exception.